**`uv.lock` as the pin for Python packages**

`uv.lock` is what pins Python packages in a Claude plugin directory plugin from an organization with Verified status. It must be committed and have a wheel from PyPI for each package, and the server must start with `uv run`. A PyPI version alone, as below, isn't a pin, because a project's owner can add files to a release after it's published:

```bash
uvx <package>==1.2.3
```